A report designer sees a low-resolution warning in the chart check's output, followed by a passing result, and asks how both can be true. In the initiating-coverage skill from Anthropic's financial-services repository, the `verify_charts()` function of Task 4 checks file sizes because a 300 DPI chart should be larger than 50 KB. It samples only the first 5 chart files and warns that any under 50 KB may be low resolution:

```python
for chart in chart_files[:5]:  # Sample first 5
    size = os.path.getsize(chart) / 1024
    if size < 50:
        small_files.append(chart)
```

The warning does not affect the final pass/fail verdict, which depends only on the mandatory charts and the total count. Charts beyond the first five are not tested against the 50 KB threshold.